Numbers in a data engineer's dashboard look wrong, and her service talks to its Postgres database with hand-written SQL. She would like Claude to look at the actual rows. The claude-automation-recommender skill in the Claude Code Setup plugin recommends PostgreSQL MCP, an MCP (Model Context Protocol) server for direct PostgreSQL database access. It lists four occasions: raw PostgreSQL use with no ORM layer, database migrations and schema management, data analysis with complex queries, and debugging data issues by inspecting actual data. Her case matches the first and the last.

The skill names separate servers for two other database platforms. It recommends Neon MCP for Neon serverless Postgres users and Turso MCP for users of the Turso/libSQL edge database.